**`ref` and `sha` for git-based plugin sources**

`ref` and `sha` are the two things that a git-based plugin source can be pinned to in a Claude Code marketplace. A source is the `source` value of a plugin entry in `marketplace.json`, and it tells Claude Code where to fetch that one plugin. When it is git-based, the marketplace owner can pin it with either a `ref` or a `sha`.